`Apply complete!` is on the screen, and the developer of a gardening-advice app has blocked out the afternoon to build Anthropic's access roles one at a time.

That afternoon is free. The app uses customer-owned storage on Amazon S3, part of Enterprise Frontier Safeguards (EFS, in beta) on Claude Platform. The Terraform file came from the **Create in AWS** step of the Claude Console's **Connect storage** dialog, and the apply that created the bucket and its KMS key also created all seven IAM roles. The CloudFormation option works the same way: the deployed stack includes the roles, so no separate command follows.

Creating roles by hand is required only with the third option, **Your own tooling**. After a Terraform apply or a CloudFormation deploy, the developer returns to the dialog and clicks **Test setup**.